**From recent work to graded tasks**

Tests passing, clean lint, unchanged behavior and a followed policy are checks that define whether Claude Code did a task acceptably. Pair such checks with the prompt for the task, and the result is one eval. The tasks are real ones from recent work, each recorded with the outcome that was expected or accepted. A platform engineer collects between 20 and 50 of them, and together they form the eval suite that Claude Academy's AI-native SDLC playbook recommends running in CI.